The Claude for Foundation Models package, a beta Swift library for calling Claude through Apple's Foundation Models framework, omits several Claude API features. They include:

- prompt caching controls (caching is applied automatically, with no configurable TTL or breakpoint placement)
- stop sequences
- batch processing
- the Files API
- token counting
- beta headers

Each one is missing because Apple's provider protocol has no representation for it. The list gives examples and is not exhaustive: any other feature that the protocol cannot express is also unavailable.